**Can Terraform hand my deploy script a ready-made body for creating a Managed Agents session, or must the script assemble it?**

Terraform can build the entire body. The `managed-agents/coding-agent` example in the `anthropics/terraform-provider-anthropic` GitHub repository shows the pattern: it renders the whole session request as a single output named `session_request`. In a configuration that defines this output, your script prints the body with one command:

```bash
terraform output -raw session_request
```

Pass what it prints to the SDK's method for creating a session. The script still makes that call itself, because sessions aren't resources in the Anthropic Terraform provider. The example lives under `examples/managed-agents/coding-agent` in the repository.